**Managing who belongs to a Zoom Phone role**

Putting members into phone roles, seeing who is in a role and taking members out are three separate Zoom Phone API calls, with a write, a read and a delete scope respectively. In the granular OAuth scope tables of the Zoom plugin (anthropics/knowledge-work-plugins), all three act on the same resource, `role_member`. The full names are `phone:write:role_member`, `phone:read:role_member` and `phone:delete:role_member`, plus an `:admin` or `:master` suffix.

```
phone:write:role_member:master
phone:read:role_member:master
phone:delete:role_member:master
```